**Archive Agent on Claude Platform on AWS**

Claude Platform on AWS serves the beta Archive Agent endpoint, which archives a Managed Agents agent, at a host that includes the AWS region. The example POST sends the version, beta and workspace ID headers and uses AWS SigV4 credentials:

```bash
curl https://aws-external-anthropic.$AWS_REGION.api.aws/v1/agents/$AGENT_ID/archive \
    -X POST \
    -H 'anthropic-version: 2026-10-21' \
    -H 'anthropic-beta: managed-agents-2026-04-01' \
    --aws-sigv4 "aws:amz:$AWS_REGION:aws-external-anthropic" \
    --user "$AWS_ACCESS_KEY_ID:$AWS_SECRET_ACCESS_KEY" \
    -H "x-amz-security-token: $AWS_SESSION_TOKEN" \
    -H "anthropic-workspace-id: $ANTHROPIC_AWS_WORKSPACE_ID"
```

The workspace ID travels in the `anthropic-workspace-id` header.